While reviewing plugin code for a workshop, an instructor notices that suggested prompts reach the input box in two ways. One puts real, editable text there after a key press; the other shows a dim hint without any press. He needs to tell students which call does which.

The next-steps plugin from the anthropics/claude-plugins-community repository uses a different call for each. A press on a suggestion calls `$.prompt.fill`, which writes that prompt into the box as a draft for the user to edit and send with Enter. The top suggestion is passed to `$.prompt.suggest`, and it shows as the box's dim ghost text, which Tab accepts.

For his slide, the mapping is short: `$.prompt.fill` follows a press, and `$.prompt.suggest` receives only the top suggestion. The plugin never submits a prompt on its own by either route.